**Briefing: the Control Chrome extension for Claude**

Control Chrome is an extension listed in the Claude plugin marketplace, at claude.com/marketplace/plugins/control-chrome. Its one-line description reads "Control Google Chrome browser tabs, windows, and navigation", and the listing carries an "Add to Claude" link.

*Purpose.* The extension allows Claude to interact with the Google Chrome browser. Four kinds of work fall within its stated scope:

- Tab management
- Navigation
- Page content reading
- Browser automation

*Mechanism.* Control Chrome operates the browser programmatically, which means through code. The interface it relies on for this is Chrome's AppleScript API. An API, or application programming interface, is a set of commands that one program exposes so that another program can operate it. In this arrangement Chrome exposes the AppleScript API, and the Control Chrome extension uses it to control the browser for Claude.

*Relationship to Google.* The browser being controlled is Google Chrome, and the word Chrome appears in the extension's name, but the extension has no tie of affiliation to Google. The marketplace listing says so in a single sentence: "This extension is not affiliated with or endorsed by Google." Using Chrome's AppleScript API therefore does not make Control Chrome a Google-endorsed extension.